**Finding the message identifier for `rewind_files()`**

Reverting a session's file changes in the Python Claude Agent SDK is done with `rewind_files(user_message_id)`, which needs a message identifier as its argument. The method shipped in release 0.1.15, and release 0.1.17 then made it easier to call by exposing the identifier directly on a response type. The value sits on `UserMessage`, in the field named `uuid`.